Crossword setters use a small web studio where Claude drafts clue lists as files. One setter asks for a new draft under a name that last month's finished puzzle already uses, and the developer has to decide what the save should do.

In the Claude API text editor tool (`text_editor_20250728`), this is the `create` command, whose inputs are `path` and `file_text`. It creates the file or overwrites it, so an existing puzzle would be replaced by the new text. The handler therefore makes a backup if the file already exists. A Python version, where `target` is the path after it was resolved and verified as inside the project root:

```python
import shutil

if target.exists():
    shutil.copy2(target, target.with_name(target.name + ".bak"))
target.write_text(file_text)
```

The tool is client-executed, which makes the backup the application's job. The `.bak` suffix is this developer's choice.